A bike shop owner's inventory program isn't among the tools Claude can currently reach, and he wants to know whether anyone has published a way in. The build-connector skill in Anthropic's Small Business plugin handles this by searching the MCP Registry, which shows whether an MCP server for the tool exists anywhere in the open ecosystem. This step runs only after `ToolSearch`, the check for connectors already configured in the session, comes up empty. Claude first checks `ToolSearch` for a `SearchMcpRegistry` tool, which some hosts expose natively, and calls it with the product name if it is available. Otherwise Claude calls `WebFetch` on this address:

```
https://registry.modelcontextprotocol.io/v0.1/servers?search=<exact product name>
```

That endpoint is a public, no-auth API with the same underlying data.